An enablement lead at a software company, Farah, is charting how staff use each other's Claude artifacts. She wants to mark on her chart when rankings began showing and when members started getting suggestions picked for them. Searching the settings events for "achievements" as a type name finds nothing.

The Claude Compliance API uses other names. In `GET /v1/compliance/activities`, she looks through the `updates` array of `ClaudeOrganizationSettingsUpdated` activities. The Achievements setting, which shows members achievements and rankings for the artifacts shared across the organization, is logged as `artifact_badges_enabled`. The setting that recommends artifacts shared across the organization to each member is logged as `artifact_personalized_recommendations_enabled`.

Each entry reports `previous_value` and `current_value` as optional booleans that may be null, which shows her the direction of the change.